The `zoom-video-sdk-android` skill in the partner-built Zoom plugin (Anthropic's `knowledge-work-plugins` repository) has a numbered "Start Here" list of nine files. It opens with `android.md`. Two concept files follow, `concepts/lifecycle-workflow.md` and `concepts/architecture.md`, and then come `examples/session-join-pattern.md` and `scenarios/high-level-scenarios.md`. Items six to eight are references: `references/android-reference-map.md`, `references/environment-variables.md`, and `references/versioning-and-compatibility.md`. The ninth and last entry is `troubleshooting/common-issues.md`.